The owner of a three-person violin repair shop reasoned that her trade is so unusual that any "trend" about it would point straight back to her business. Anthropic's Clio system, which analyzes usage patterns in a privacy-preserving way, is designed with this small-group problem in mind. When Clio is used for research or for aggregate analysis of product usage, it applies multiple privacy safeguards. Two of them are minimum aggregation thresholds, which set a floor for how much data an insight must combine, and automated verification. Together the safeguards aim to ensure that results do not reveal information about individuals or about small groups of customers. The safety-focused version of Clio is a separate case, since its results can be linked to individual accounts and are visible only to a small number of authorized staff.